**Where's the well-known config URL for signing in with Claude? And can I just paste the public keys into my config file?**

The discovery document for signing in with Claude (beta) is served here:

```
https://identity.anthropic.com/users/.well-known/openid-configuration
```

Its `issuer` field is `https://identity.anthropic.com/users`. As for the keys, don't hardcode them. The discovery document has a `jwks_uri` field that points to the key set used to sign ID tokens, and your app should fetch the signing keys from there. The value of `jwks_uri` is `https://identity.anthropic.com/users/jwks.json`. Notice that the issuer and key set are on `identity.anthropic.com`, while the authorization and token endpoints are on `auth.claude.com`.